**Q: Every call I make to the Safety Cases API comes back 400. Listing, reading, all of it. Where do I start?**

When the failure is uniform across all Safety Cases API requests, two setup items are the ones to verify. First, confirm that the Compliance API is turned on; if it is off, go through the Compliance API setup to enable it. Second, inspect the outgoing requests and make sure that each one carries the `anthropic-version` header. Check both items, even if the first turns out to be wrong. A 400 that appears on message reads (requests to read a flagged message) has its own diagnosis, which starts from the value in `error.details.error_code`.